Daniel, a technical architect, likes to know how a tool picks its route before he recommends it. His team is trying a Claude Code add-on for Salesforce that has several ways of getting work done, and he wants to know which one comes first.

The Salesforce Development plugin has a stated order. Its Claude marketplace listing says: "Capabilities resolve in three tiers: skills first, then the Salesforce CLI, then Salesforce MCP." The first tier is the plugin's validated skills, such as `platform-apex-generate` for Apex classes and `dx-org-manage` for org operations. The second tier is the Salesforce CLI, the command-line tool that provides commands such as `sf org login web`. The third tier is Salesforce MCP, which refers to the Salesforce-hosted MCP servers that the plugin works through. Daniel can therefore tell his team that skills take priority over both the CLI and MCP.